An interior design firm wants clients to review room plans over video in a phone app that carries the firm's own look. The freelance developer hired for the job wonders who supplies the call screen and how participants interact during a call.

His project matches the first scenario in the React Native reference of the Zoom Plugin's Video SDK skill, the "Branded mobile collaboration app." The Zoom Plugin is a partner-built Claude plugin for Zoom integrations in the anthropics/knowledge-work-plugins GitHub repository.

The reference gives two directions for this kind of app built with the Zoom Video SDK for React Native. First, build a custom session UI/UX, meaning the interface and user experience of the call, with your own controls. Second, handle in-session interactions with chat plus the command channel. The developer therefore plans to design the screen and buttons himself and to use both chat and the command channel.